Watching a workflow run progress, stating how it ended and reporting what it cost are all possible without seeing the plan the agent wrote. A Claude Managed Agents (beta) client can, for instance, track runs through the `workflow_run.created` and `workflow_run.status_ended` events. For these jobs there is no reason to pay for a turn in which the agent prints its dynamic workflow.